Hookify rule patterns, which use Python regex syntax, can be tested from the command line with a short Python call. The `/hookify` command file of Anthropic's hookify plugin for Claude Code gives this one-liner as a troubleshooting step for rules that do not trigger:

```bash
python3 -c "import re; print(re.search(r'pattern', 'test text'))"
```

The word `pattern` stands for the rule's regex, and `test text` stands for the string that it should match.